# Collection paths and item paths in the Zoom Calendar API

The Zoom Calendar API has more operations than paths. The inventory in `references/calendar.md`, part of the rest-api skill of the partner-built Zoom plugin in anthropics/knowledge-work-plugins, lists 28 operations over 16 path templates, because one path can accept several HTTP methods. The file mirrors Zoom's official API Hub OpenAPI document and takes its methods and paths from that document's `paths` object. It sorts the operations under 7 tags: acl and calendar list have 5 each, calendars has 4, events has 9, settings has 3, and colors and freebusy have 1 each.

Several tags pair a collection path, which addresses a whole set, with an item path, which addresses one member.

The acl tag, covering ACL (access control list) rules, shows the full pattern. On the collection `/calendars/{calId}/acl`, GET lists rules (`Listacl`) and POST creates one (`Insertacl`). On the item `/calendars/{calId}/acl/{aclId}`, the operations are `Getacl` (GET), `Patchacl` (PATCH) and `Deleteacl` (DELETE).

Five of the nine event operations have the same shape. `Listevent` (GET) and `Insertevent` (POST) share `/calendars/{calId}/events`, while `Getevent`, `Patchevent` and `Deleteevent` use GET, PATCH and DELETE on `/calendars/{calId}/events/{eventId}`.

Settings use a narrower version. GET `/calendars/users/{userIdentifier}/settings` (`Listsettings`) lists all calendar settings of the authenticated user. One setting is read with GET (`Getsetting`) or patched with PATCH (`Patchsetting`) at `/calendars/users/{userIdentifier}/settings/{settingId}`.